`sync_status` on a plugin marketplace object reports the outcome of the marketplace's most recent synchronization. In the Plugins API for Claude Enterprise organizations, its named values are `success`, `in_progress`, `failed_content`, `failed_transient`, `failed_auth` and `failed_limits`; a value not yet named is returned as stored. The field is null until a synchronization is first attempted. For a `manual` marketplace, whose Plugins are uploaded, it is therefore always null.